A podcast transcript search service already instruments its HTTP client, which adds tracing headers to every outgoing request. The developer wants the Anthropic SDK to leave those headers to the existing instrumentation while still recording its Claude requests.

The Anthropic SDK's OpenTelemetry option `propagation` covers this case. It is on by default, which means the SDK sends trace context (in headers such as `traceparent`) and baggage headers with requests. Turning it off stops those headers, and the SDK continues to emit spans, its trace records of requests. He sets:

```bash
ANTHROPIC_OPEN_TELEMETRY_PROPAGATION=false
```

If his client is given `open_telemetry` in code, the variable is overridden, and `propagation` has to be set there. The option exists in every SDK except C#. Go exposes it as `option.WithOpenTelemetryPropagation()` and Rust as `OpenTelemetry::propagation()`.